"It ran in the cloud, so the cloud list should have it" was the assumption behind a test in an edtech company's export tool, and the test fails for a scheduled Claude Code job. In the Compliance API on Claude Platform (session endpoints for Claude Enterprise organizations), running in the cloud does not make something a remote session. The session endpoints do not return Claude Code cloud sessions, including Claude Code cloud scheduled tasks. The exception is a cloud session that belongs to a project in the new projects experience, which counts as a remote session; that coverage is in beta. The remote session endpoints (`/v1/compliance/apps/sessions/remote`) return sessions from Cowork, Claude Tag, Claude Duet, and the new projects experience only, so the test should expect the job to be absent unless it belongs to such a project.